**I've always given Claude a thinking budget in tokens. Claude Sonnet 5 returns a 400 for it. Is my number wrong?**

The problem is the thinking type itself. A token budget belongs to extended thinking, which is deprecated. In the Messages API it's the `"enabled"` type, and `budget_tokens` is required with it:

```json
{"thinking": {"type": "enabled", "budget_tokens": 8000}}
```

Five models accept that shape: Claude Mythos Preview, Opus 4.5, Haiku 4.5, Opus 4.6, and Sonnet 4.6, with the last two marked deprecated. Claude Sonnet 5 returns a 400 error for `"enabled"`, and so do Opus 4.7, Opus 4.8, Opus 5, Opus 5.5, Opus 5.6, Sonnet 5.5, Sonnet 5.6, Haiku 5.5, Fable 5, 5.1 and 5.2, and Mythos 5, 5.1 and 5.2.

For Claude Sonnet 5, send `{"type": "adaptive"}` without `budget_tokens`, or leave `thinking` out.